A gross margin of 100% can show up in QuickBooks for a business that plainly has costs, if those costs were recorded in an operating expense account. Skills in Anthropic's Small Business plugin do not pass that margin on. They tell the owner that the books have no cost-of-goods split. The condition for this, as given in the plugin's QuickBooks report traps file, is nonzero expenses alongside a value of 0 in `totalCogs`.